**Permissions and the sandbox in Claude Code 2.1.326**

Claude Code, Anthropic's agentic coding tool for the terminal, checks permissions before it acts and can run commands inside a sandbox. Version 2.1.326 revised both layers.

*Bash.* Permission checks for Bash were improved so that some commands now ask first. Where no one can answer, those commands are refused. The Bash sandbox's protections were also improved on macOS, Linux and WSL. On Linux, the sandbox instructions given to Claude now explain that a server is reachable only from the command that started it.

*Code Mode.* Permission checks in Code Mode were improved as well, and more sandboxed commands now ask or are refused. The release also allowed Code Mode to be turned on while agent teams are enabled. Anyone who had already turned it on will find that sessions with teams on now start in Code Mode.

*The mods folder.* Edits in a session's mods folder ask more often, and sandboxed commands can write to fewer folders. If every edit there asks, remove any link in that folder that points to an unreadable path or a network path.

*Trusting a folder.* The folder trust prompt appears at launch and in `/cd`. In both places it now names the project settings files that Claude Code will load. At launch it also marks the files that run commands.

*Rules on the command line.* A startup warning now appears when the value of `--allowedTools`, `--disallowedTools` or `--tools` contains an entry that doesn't look like a complete rule.